The Vocal Remover plugin, made by MegaScenes and listed in the Claude marketplace, includes two components. One is Megascenes Vocal Remover, which connects to megascenes.com. The other is named `vocal-remover`, and it is described as being for requests such as removing the vocals from a song or splitting a song into stems.